**Plugin numbers for four hundred laptops**

Fatima administers Claude Code for a logistics company. Each quarter she sends engineers a survey asking which plugins they use, and about a third reply.

Plugin usage is recorded on each person's machine, but an organization's administrator can measure plugin cost and usage across every machine from either of two sources:

* **OpenTelemetry events**: Claude Code exports these to the organization's own backend once an exporter is configured.
* **Analytics API**: this is served from Anthropic's records and needs no exporter. On the Enterprise plan, `GET /v1/organizations/analytics/plugins` returns plugin install and invocation counts.

If Fatima's company already runs a telemetry backend, she can configure the exporter and query events such as `claude_code.plugin_loaded` there. If it is on Enterprise and has no exporter set up, the Analytics API gets her install and invocation counts without one.